# Prompt review: an example block for a tweet classifier

A teammate submitted this addition to a prompt that asks Claude to label tweets "Positive" or "Negative". The goal is to handle sarcasm with an example, that is, a sample input paired with its correct answer.

```
Oh yeah, I really needed a flight delay tonight! Excellent!
Negative
```

**Comment 1: two of the three key elements are missing.** An example for Claude should have a clear introduction, XML tags for structure, and concrete content that demonstrates the desired behavior. The content is well chosen, since the tweet sounds cheerful and is actually a complaint. It still needs a lead-in, such as "Here is an example input with an ideal response", and tags such as `<sample_input>` and `<ideal_output>`.

**Comment 2: name the corner case.** A corner case is an input that could easily be misclassified. A good pattern for teaching one is to state a warning and attach the example to it. Here the warning, followed by "For example:", also does the work of the introduction.

**Comment 3: explain the answer.** Results improve further when a brief note says why the example is ideal. It goes right after the closing `</ideal_output>` tag and reinforces the qualities that matter. A meal-planning prompt might use: "This meal plan is well-structured, provides detailed information on food choices and quantities, and aligns with the athlete's goals and restrictions." The classifier needs a sentence of its own.

Suggested revision:

```
Be especially careful with tweets that contain sarcasm.
For example:
<sample_input>
Oh yeah, I really needed a flight delay tonight! Excellent!
</sample_input>
<ideal_output>
Negative
</ideal_output>
The words sound enthusiastic, but the tweet is a sarcastic complaint about a delay.
```